**Why a gateway's replies can vanish before reaching the Claude Office add-in**

A browser silently discards a cross-origin response that lacks CORS headers. This affects the Claude for M365 add-ins, since their taskpane is served from `https://pivot.claude.ai` and every call to an organization's LLM gateway therefore crosses origins. Answering the OPTIONS preflight correctly is insufficient. GET responses, POST responses, OPTIONS responses, and error responses all need the origin allowed. The gateway does this by sending the `Access-Control-Allow-Origin` header on each of them, with either of these values:

```
Access-Control-Allow-Origin: https://pivot.claude.ai
Access-Control-Allow-Origin: *
```